**I want to add a variable validation that checks skill IDs against a fixed pattern and length before passing them to `anthropic_skill`. The format is stable, right?**

No. In the `anthropic_skill` data source of the Anthropic Terraform provider (`anthropics/anthropic`), the format and length of skill IDs may change over time, so a check on a fixed pattern or length could later reject valid IDs. The warning covers both places where the ID appears. One is `skill_id`, the optional argument that you set to name the skill you want. The other is `id`, a read-only attribute that the data source returns. Each is a String and a unique identifier for the skill. Pass the value through as a plain string without depending on its shape.